Nadia, a school administrator, asked Claude to reserve the gym through a scheduling connector. The reservation didn't happen, and nothing in the conversation said why. The developer, Piotr, traced it to a question about the start time that came back cancelled, a case his server didn't handle.

The question was an elicitation request, which a remote Model Context Protocol (MCP) server sends to ask the person using Claude for input during a tool call. On specification version 2026-07-28, `cancel` can arrive at once when Claude can't show the request, or when the tool call times out. After `cancel`, Piotr's server should return an ordinary result that says the request wasn't answered, for example that no start time was given. Claude can then tell Nadia what happened.